Order matters when you bring a new release of self-hosted Claude Managed Agents up on Kubernetes. The database migration and server start come first, and the dispatcher that manages sandboxes returns only once that step has succeeded. Anyone connecting through `kubectl port-forward` restarts that command at the end. In Helm terms, this means running `helm upgrade` on the server chart at `kubernetes/server/chart`, waiting for success, and then running it on the sandbox chart at `kubernetes/chart`.